# Decision guide: which Claude Code agent proxy change leaves which audit event

The Claude Code agent proxy injects secrets into requests that Claude Code sessions send to approved external services. A *credential* holds such a secret and belongs to a *profile*, which is a named, reusable bundle of access policy that administrators bind to parts of the organization. Changes to these objects appear in the Compliance API feed, `GET /v1/compliance/activities`. Credential events contain names and settings only, never the secret material.

**Changing a credential**

- To store a new secret, create a credential: `ccr_agent_proxy_credential_created`.
- To rename it or change its allowed host patterns, update it: `ccr_agent_proxy_credential_updated`. Nothing else can be updated.
- To replace the secret, rotate it: `ccr_agent_proxy_credential_rotated`. Rotation is the only way to replace a secret. The name, profile and allowed hosts carry over to a new credential identifier, and whatever referenced the old credential uses the replacement.
- To retire the secret, delete it: `ccr_agent_proxy_credential_deleted`. The secret is removed and can no longer be sent to any host.

**Changing where a policy applies**

- Binding applies a profile's policy to Claude Code sessions in one scope: `ccr_agent_proxy_profile_bound`.
- Unbinding withdraws it from that scope: `ccr_agent_proxy_profile_unbound`.
- Deleting removes it from everything it was bound to: `ccr_agent_proxy_profile_deleted`.
- New profiles and configuration edits appear as `ccr_agent_proxy_profile_created` and `ccr_agent_proxy_profile_updated`.

**Redirecting traffic**

A *destination* is a server to which a rule can send a session's allowed outbound requests in place of the host each request names. Look for `ccr_agent_proxy_destination_created` and `ccr_agent_proxy_destination_deleted`. The Claude Code agents themselves are tracked by `ccr_agent_created` and `ccr_agent_deleted`.